**Q: My agent removes tools from the `tools` list once it no longer needs them, and it tidies up old messages too. A few turns in, the Claude API sometimes returns a 400. Related?**

A: It can be. Once a Messages API request has been sent, its `system` prompt, its `tools` and its messages should stay unchanged for the rest of that conversation. If any of them is altered and you then send `thinking` blocks back to a model with preserved thinking, the API can return a 400 error. Dropping a tool changes `tools`, and tidying the history changes the messages. Settle the system prompt and the tool list before the first request, then only append: the response's `content` unchanged as an `assistant` message, followed by the next `user` message.